Diligence reviewers keep turning up things that must happen before closing, and the deal's project coordinator worries that some never reach the master list. Mode 2 of the closing-checklist skill, in the corporate-legal plugin of Anthropic's claude-for-legal repository, is the "self-updating" part that handles this. It is triggered when an upstream skill produces a finding with a pre-closing action, and it ingests three kinds of output. From `diligence-issue-extraction` it takes any finding flagged for a closing action: a consent, shareholder vote, board resolution, regulatory filing, release, escrow mechanic or pay-off letter. From `material-contract-schedule` it takes change-of-control provisions, anti-assignment clauses and MFN triggers surfaced while the schedule is built. It also ingests `deal-team-summary` output. The skill stresses that the intake covers more than consents, so a pay-off letter found in diligence is appended just as a counterparty consent is.